**Q: I assumed a Claude Code self-hosted runner with `--defer-shutdown-max-min` just ignores the first SIGTERM. Won't it keep picking up new sessions, then?**

It doesn't ignore the signal. On the first `SIGTERM` or `SIGINT`, a runner started with `--defer-shutdown-max-min` stops taking new work. What it postpones is the drain, the graceful shutdown of the sessions it already holds. Those sessions continue to be served for up to the number of minutes you set.

The runner also keeps polling during this time. That polling is what stops the control plane from requeuing its sessions to other runners while it is still serving them. This behavior needs Claude Code v2.1.238 or later. Self-hosted environments, which run Claude Code cloud sessions on runners inside your network, are in public beta on Team and Enterprise plans.